**Latency budgets and task length**

A latency budget, the target shown beside elapsed time on an agent team's shared clock line (such as `[elapsed 252s / 600s]`), works better for longer tasks than for brief ones. The Claude Cookbook notebook "Multi-agent teams under latency pressure and budgets", which defaults to `claude-fable-5-1`, gives the reason: when the whole task takes a minute or two, half of that leaves little room to do any of the work. Claude may then overrun the budget rather than abandon the task. The approach is not fully tested on Claude Opus 5 and earlier models.